A colleague on leave built the container stack for a film festival's submissions agent, using a second configuration file named `docker-compose.egress.yml` and a project name of his own. The volunteer who inherited it must now restart services to enable uploads and wants her commands to act on the same stack.

For a self-hosted Claude Managed Agents stack on Docker Compose, two environment variables handle this. Set them in the terminal where Compose commands run.

When the stack uses extra Compose files, list every file in `COMPOSE_FILE`. The list must include `docker-compose.yml` itself and any `docker-compose.override.yml`, not just the extras:

```bash
export COMPOSE_FILE=docker-compose.yml:docker-compose.egress.yml
```

When the stack has a custom project name, export that name as `COMPOSE_PROJECT_NAME`.

In the same terminal, run `unset ANTHROPIC_BASE_URL ANTHROPIC_API_KEY ANTHROPIC_AUTH_TOKEN`. She can then follow the steps to turn on the Files API, which is in preview.